**Async tools: intended use and requirements**

Async tools let an application on the Claude API respond to a tool call at once and supply the tool's result later. They are meant for custom tools that take minutes. Without them, a tool that needs 5 minutes leaves the agent silent on every call. The requirements are a model that supports async tools and a tool loop that you wrote yourself. If your requests go through an SDK or the CLI, use the latest version. Some features have limits with async tools, and some aren't available with them at all.